Owen's infrastructure team reaches Claude through Claude Platform on AWS. He found a colleague's command for looking up a skill's version, but it targets `api.anthropic.com` with an Anthropic API key, and Owen has AWS credentials.

On Claude Platform on AWS, the beta Skills API's Get Skill Version request goes to a host that contains the AWS region, is signed with AWS SigV4, and names a workspace:

```bash
curl https://aws-external-anthropic.$AWS_REGION.api.aws/v1/skills/$SKILL_ID/versions/$VERSION \
    -H 'anthropic-version: 2026-10-21' \
    --aws-sigv4 "aws:amz:$AWS_REGION:aws-external-anthropic" \
    --user "$AWS_ACCESS_KEY_ID:$AWS_SECRET_ACCESS_KEY" \
    -H "x-amz-security-token: $AWS_SESSION_TOKEN" \
    -H "anthropic-workspace-id: $ANTHROPIC_AWS_WORKSPACE_ID"
```

The region appears twice, in the host and in the `--aws-sigv4` value. Owen's access key ID and secret go in `--user`, his session token in `x-amz-security-token`, and the workspace ID in `anthropic-workspace-id`. `VERSION` is a version ID or `latest`.